**Q: I clicked the sign-in button in the Claude Code panel in VS Code and no browser window ever popped up. Am I stuck?**

You can finish the sign-in by hand. When the browser doesn't open, the Claude Code extension for VS Code gives you this fallback:

1. Find the URL shown in the chat panel, the pane where you talk with Claude.
2. Go to that URL yourself and sign in there.
3. Copy the authorization code you receive.
4. Return to VS Code, paste the code, and click **Continue**.

This applies to signing in with an Anthropic account, whether that's a claude.ai subscription or a Claude Console account.